A product manager at a freight-tracking company is budgeting integration work. Dispatchers use Claude in a browser, drivers use it on their phones, and the company's engineering customers work in Claude Code. She has penciled in a separate project for each group.

One remote MCP server covers all of them. A Claude plugin's MCP connector, the piece that gives Claude access to a product, points at a remote server that the developer builds and hosts. Once that server is live, people can use the product in these places:

- Claude chat on web, desktop, and mobile
- Cowork
- Claude Code

Her team builds and hosts the remote server and references it by URL in the plugin. The wide reach depends on the server being remote, since a local MCP server does not run in chat.